**Will people in the meeting see a transcription bot built on the Zoom Meeting SDK for Linux? If so, is there another route?**

They will see it. The Linux transcription bot guide in the partner-built Zoom plugin (GitHub repository anthropics/knowledge-work-plugins) describes the Meeting SDK bot as joining Zoom meetings as a visible participant. Once in, it captures raw audio and streams it to a transcription service such as AssemblyAI or Whisper.

For invisible bots, the guide names Real-time Media Streams (RTMS) as the alternative. It lists RTMS among its related use cases, linked as `real-time-media-streams.md`, with the note "Alternative: RTMS for invisible bots". In the guide's terms, the Meeting SDK for Linux gives a visible participant, and RTMS is the option for an invisible one.